**Lab exercise: federate a GKE namespace's worker to the Claude API**

In this lab, a worker in the `prod` namespace of a Google Kubernetes Engine (GKE) cluster gets Google-signed identity tokens that Workload Identity Federation can exchange for short-lived Claude API access tokens.

**Task 1.** Enable GKE Workload Identity on the cluster.

**Task 2.** Bind the Kubernetes service account to a Google service account. The binding is an annotation whose value is the Google account's email:

```yaml
apiVersion: v1
kind: ServiceAccount
metadata:
  name: inference-worker
  namespace: prod
  annotations:
    iam.gke.io/gcp-service-account: inference-worker@my-project.iam.gserviceaccount.com
```

**Task 3.** Request a token from the GKE metadata server with `audience=https://api.anthropic.com&format=full` in the query, and decode it. (The gcloud CLI way to get a token with the email is `gcloud auth print-identity-token --audiences="https://api.anthropic.com" --include-email`.)

*Expected result:* the issuer is `https://accounts.google.com` and the `email` claim is present, because `format=full` was sent. The issuer, the `email` claim and the fetch URL are identical to those on Cloud Run and Compute Engine (GCE), so the Anthropic configuration needs no GKE variant. Three more claims appear in a `format=full` GKE token: `google.compute_engine.project_id`, `google.compute_engine.zone` and `google.compute_engine.instance_name`.

**Task 4.** Tighten the federation rule, the Anthropic resource that matches token claims to an Anthropic service account. Its `condition` matcher takes a Common Expression Language (CEL) expression and can reference those three claims to limit access to a specific cluster or node pool. Start with:

```text
claims.google.compute_engine.project_id == "my-project"
```